Max output for Claude Sonnet 4.6 is not one number, since the ceiling depends on which API carries the request. The synchronous Messages API stops at 128K tokens. The Message Batches API can go as high as 300K tokens, a beta capability that requires this beta header:

```
output-300k-2026-03-24
```

The larger figure applies to batch requests with that header, not to synchronous calls.